Three points separate two setups on a shortlist at a greenhouse-controls company, where a developer is picking a model to read humidity plots. He is ready to declare a winner. Anthropic's Chartography scores, from Surge AI's 100-question chart-reading set run on Claude Managed Agents, do not support so fine a call: each score pools two runs per configuration (three for Claude Opus 5.5), and run-to-run spreads reached up to 10 points.

Outside numbers cannot break the tie either. Claude Sonnet 4.6 graded these runs instead of the benchmark's reference judge, and the runs used tools, so the scores compare only with one another. They do not compare with the published leaderboard. Nor do they compare with the Chartography results in the Claude Opus 5.5 system card, which use a different grader and run at `max` effort.